A product manager is tired of features that need three teams and weeks of scheduling before anything ships. He asks whether AI assistance changes that waiting. Anthropic's 2026 Agentic Coding Trends Report says it can: tasks that once required weeks of cross-team coordination can become focused working sessions.

The report ties this to an expansion in what one engineer can do. Citing Anthropic research, it says engineers can now work effectively across frontend, backend, databases and infrastructure, because AI fills in knowledge gaps while humans provide oversight and direction. That capability expansion, according to the report, enables tighter feedback loops and faster learning. The wording on coordination is "can become," so the product manager is reading a statement of what is possible, not a promise about every task on his roadmap.